A customer experience designer at a retail bank is writing the opening screens for an automated chat assistant. A colleague suggests making it feel as much like a human employee as possible and tucking the "talk to a person" option out of sight.

Anthropic's October 30, 2025 article "Building AI agents for financial services" points the other way, stating that transparency matters for customers. It gives three pieces of advice. The service should make it clear when customers are interacting with an AI agent versus a human. It should explain what the agent can and cannot do. It should also provide straightforward pathways to human specialists when needed. The article's reasoning is that this clarity builds confidence and encourages broader adoption of AI-assisted services, and it holds that trust-building matters as much as technical deployment.